**Four teams, four Kubernetes namespaces, all on SPIRE, all wanting Claude. How many federation rules and service accounts is that?**

Four of each. With Workload Identity Federation for the Claude API, a federation rule matches a workload's SPIFFE ID and maps it to an Anthropic service account. Give every namespace its own rule and its own service account rather than widening one rule's `subject_prefix` until it spans them all.

For a namespace named `inference`, the rule can use `spiffe://prod.example.com/ns/inference/*` and target that team's `svac_...` account. Repeat the pattern with each other namespace's path. Each workload then gets its own rule's `fdrl_...` ID in `ANTHROPIC_FEDERATION_RULE_ID`. Require `audience` on all four rules.